**`client.beta.organization.api_keys.update()`**

`api_keys.update()` modifies an existing API key through the Claude Admin API in the Anthropic Python SDK. The first argument is the key's ID, which starts with `apikey_`. Passing `status="inactive"` deactivates the key, and passing `name` renames it.

```python
client.beta.organization.api_keys.update("apikey_...", status="inactive", name="New Key Name")
```

The call above does both at once. It is available in SDK releases from August 26, 2026 on, and the TypeScript SDK spells the sub-resource `apiKeys`.